**What is the policy-starter skill in claude-for-legal?**

It's a skill in the ai-governance-legal plugin, which lives in Anthropic's claude-for-legal GitHub repository. Its job is to draft a firm AI usage policy from published model policies (template policies issued by outside bodies), adapted to your team's practice profile. The practice profile is the plugin's record of how your team works, learned from your AI policy, a reference impact assessment and your key vendor AI agreements.

The skill describes itself as a research-and-synthesis tool. What comes out is a draft for an attorney to review and adopt, and it is explicitly not a finished policy.